**"Running outside your organization's sandbox, which couldn't start"**

A Claude Desktop SSH remote session that says shell commands on the host "are running outside your organization's sandbox, which couldn't start" has a sandbox that is enabled but not running. Missing dependencies on a Linux host are one possible cause. The order of repair is to check the host, install Claude Code's sandbox dependencies there, and then open a new session. In the event that the organization's OpenTelemetry collector receives, this condition has the `reason` `cannot_start`. The check behind it needs Claude Desktop 2.26454.0 or later.